**Q: I'm based outside the US. Is the Skills Over MCP call locked to one time slot? I heard it never moves from 9 AM Pacific.**

It can move. 9:00 AM Pacific is the default start time for the weekly Working Session of the Skills Over MCP Working Group, the Model Context Protocol (MCP) group that maintains the Skills extension. Sessions may occasionally be scheduled earlier to better accommodate non-US time zones. An earlier start is the exception, so expect 9:00 AM Pacific on most Tuesdays. The session runs for 60 minutes and is open to all participants. Because the time can change, check the listing at meet.modelcontextprotocol.io, where the group's meetings are published, before you block out your calendar.